A Claude Tag Bundle may hold repository access that does not show up when its repositories are read, and an update normally keeps that access as it is. The one case that removes some of it is adding an `owner/*` entry: access to a repository that Claude's GitHub App no longer reaches in that GitHub organization is then dropped. This is the behavior of Update Bundle Repositories, the Claude API's beta endpoint at `POST /v1/organizations/claude_tag/bundles/{bundle_id}/repositories`.